To save space, a car-repair advice app trims whitespace from each conversation summary and rewrites a few phrases before reusing it. Every request after that edit is rejected with a 400.

The summary comes from on-demand compaction (Claude API beta, header `compact-2026-09-04`), as a `compaction` block with readable `content` and a `signature`. The block has to go back exactly as the API returned it. Altering the `signature` or the `content` produces 400 `compaction_signature_invalid` or `compaction_content_mismatch`.

Added fields are rejected too. A block sent with `citations: null`, which the API never returned, gets a validation error such as `messages.0.content.0.compaction.citations: Extra inputs are not permitted`. In the Python SDK, a plain `model_dump()` adds `citations: null` and `text: null`. Code that calls `client.messages` and serializes blocks itself should use one of these:

```python
block.to_dict()
block.model_dump(exclude_none=True)
```